**`platform_billing_upgraded_to_prepaid`**

`platform_billing_upgraded_to_prepaid` is an activity type in the Claude Compliance API feed, available through `GET /v1/compliance/activities`. It records that the organization's API billing was upgraded to the prepaid plan. The `previous_billing_type` string on the entry holds the billing type that the organization had before this upgrade. The excerpt below uses "api_evaluation", one example of such a value.

```json
{
  "type": "platform_billing_upgraded_to_prepaid",
  "previous_billing_type": "api_evaluation"
}
```